Picture an agent on Claude Fable 5.1 that reads file after file with nothing new on its status line, although its system prompt asks for a note before each call. The app can track how many tool-calling steps have gone by in silence and then request a progress update directly. The request goes in a turn-scoped system message. Use it as the fallback after the system prompt. The notes show as text on the Messages API through the beta `thinking-display-updates-2026-08-18`.